**The `AnthropicVertex` client**

`AnthropicVertex` is the SDK client for calling Claude from your own code on Claude Models on Google Cloud (Google managed), the service that Google operates as part of Agent Platform. The SDK clients ask for your Google Cloud project ID and your region. Claude Code and Claude Desktop ask for the same two values, so keep them where you can find them.